Existing download code already receives signed media from the code execution tool on the Claude API. In the Python SDK, a plain Files API call is enough, with `file_id` taken from the tool result:

```python
file_content = client.files.download(file_id)
file_content.write_to_file("output.png")
```

If Claude generated that file in the sandbox and it is a supported image, video, or audio format, the downloaded copy carries a signed manifest in its metadata. That manifest is a C2PA Content Credential, and neither the request nor the response handling needs a change to obtain it.